**SOCKS proxies and the agent**

A SOCKS proxy is never handed to the agent (the Claude Code engine) in Claude Desktop on 3P, which passes along only `http://` and `https://` proxies. If the OS or the PAC (proxy auto-configuration) script answers with a SOCKS proxy, the app skips it. The agent then connects directly, or through the last `http://` or `https://` proxy named for the inference endpoint since Claude Desktop started. This limit applies regardless of how the proxy is chosen.